SDK toolsets are the suggested entry point for computer use on Claude Platform. For `computer_toolset_20260801`, the toolset that gives Claude screenshot, mouse and keyboard control, both the Python SDK and the TypeScript SDK include a computer toolset class, which is in beta. Developers are advised to begin with that class or with a partner's integration. Handling the tool calls yourself remains an option.